**If my project's settings file has its own `permissions.allow` list, does that wipe out the allow rules in my personal file?**

No. Claude Code combines list keys across settings files. When `permissions.allow` appears in both `~/.claude/settings.json` (your user settings) and `.claude/settings.json` (the shared project settings), the entries from both files apply, so each file can add to the list without removing what another file put there.

Four keys are exceptions. They hold model lists or per-model entries, and each follows its own rule instead of being combined: `fallbackModel`, `modelPicker`, `availableModels`, and `modelSettings`. Don't assume that values for those four add together across files the way `permissions.allow` entries do.